**Inviting someone to an organization through the Claude API**

When a new person should join an organization, the Claude API can invite them by email: the request is a `POST` to `/v1/organizations/invites`, and the beta reference calls it Create Invite. Seeing the invites that the organization has takes a `GET` to that same path, `/v1/organizations/invites`, which the beta reference calls List Invites. The HTTP method alone decides whether the call invites a user or returns the list.